# Incident review: a Terraform plan that picked up the Claude Tag key

**What happened.** In this example, an engineer added `anthropic_beta_claude_tag_*` resources to an existing configuration for the Anthropic Terraform provider. These resources manage Claude Tag in Slack for a Claude Enterprise organization and need an Enterprise Admin API key instead of the credentials the provider's other resources accept. She gave them their own provider block pinned to the Enterprise organization and exported the key as `ANTHROPIC_API_KEY`. The next plan failed in the older block, which was pinned to a different organization, with a message containing "refusing to plan or apply".

**Cause.** The older block named no credential and relied on the active profile. The provider takes the first credential it finds: `profile`, `api_key` or `auth_token` in the block, then `ANTHROPIC_API_KEY`, `ANTHROPIC_AUTH_TOKEN`, the profile named by `ANTHROPIC_PROFILE`, the federation environment variables, and finally the active profile. The exported key outranked the active profile.

**What limited the damage.** Every provider block on the Claude API must carry `organization_id` (cloud platforms use other arguments), and the provider compares it with the credentials' organization before planning or applying.

**A fix that did not work.** A teammate exported `ANTHROPIC_ORGANIZATION_ID` to move the pin. That variable, like `ANTHROPIC_WORKSPACE_ID` and the profile-file settings of the same names, belongs to the credential. The `organization_id` and `workspace_id` arguments come only from the provider block.

**The fix.** The older block now names its profile, which outranks all environment variables:

```hcl
provider "anthropic" {
  organization_id = "00000000-0000-0000-0000-000000000000"
  profile         = "platform"
}
```

The ID was confirmed with `ant auth status`; the Claude Console's Organization settings page shows it too. Any further non-Tag block in this configuration needs `profile` as well. Moving the Claude Tag resources to a separate configuration is the other option.